**One channel per project**

"One channel per project" is a Claude Tag convention for keeping a queue of Claude threads reviewable in Slack. With a dedicated channel, the threads and the project's working context stay in one place. A glance at that channel then shows the state of the project. It is one of three such conventions, with batching reviews and marking closed threads.